A cost value of 113 from the Claude Code Analytics API means one dollar and thirteen cents, not $113. The unit is US cents, so a report that displays dollars divides by 100. The figure is an estimate and applies to a single Claude model. It is stored in `estimated_cost.amount`, next to `estimated_cost.currency`, a field that never holds anything other than `USD`.